# Code review: watching changes to Claude's Mobile app restriction

An engineer at a company on a Claude Enterprise plan wrote a Python filter to flag audit log changes to the Mobile app restriction setting, which controls whether members can use Claude Mobile apps with their work account.

```python
WATCHED = {
    "claude_organization_settings_updated",
    "org_public_mobile_apps_enabled",
    "org_public_mobile_apps_disabled",
}
```

**Comment 1: the names mix two systems.** `claude_organization_settings_updated` is the Compliance API event for the organization setting. Audit logs use four other events, and the two for managed apps are missing.

**Comment 2: role changes are ignored.** Anyone who can manage roles can remove a custom role's restriction, even one that applies to themselves. Those changes are recorded, so the filter should include them.

**Comment 3: blocked attempts can't be counted.** The pull request proposes counting them later, but individual blocked attempts aren't logged.

The revised version keeps the systems separate:

```python
AUDIT_LOG_EVENTS = {
    "org_public_mobile_apps_enabled",
    "org_public_mobile_apps_disabled",
    "org_managed_mobile_apps_enabled",
    "org_managed_mobile_apps_disabled",
    "org_role_permission_added",
    "org_role_permission_removed",
}

COMPLIANCE_API_EVENTS = {
    "claude_organization_settings_updated",
    "rbac_role_permission_added",
    "rbac_role_permission_removed",
}

RESTRICTION_ACTIONS = {
    "Block unmanaged apps": {"taint_public_mobile_apps_blocked"},
    "Block all mobile apps": {
        "taint_public_mobile_apps_blocked",
        "taint_managed_mobile_apps_blocked",
    },
}
```

**Comment 4: read the action field on role events.** In both audit logs and the Compliance API, that field shows the restriction. Because `taint_public_mobile_apps_blocked` appears for both block options, it doesn't identify the option alone. Block all mobile apps is the one that also shows `taint_managed_mobile_apps_blocked`.